Kwame's Windows app for a real estate agency can send requests about a meeting's AI features, but it never learns what happens next. He needs somewhere to hear about requests, answers and refusals that concern all the features together.

In the Zoom Meeting SDK for Windows, controller-level AI Companion events arrive at a class implementing `IMeetingAICompanionCtrlEvent`, registered on the `IMeetingAICompanionController`. The partner-built Zoom plugin in Anthropic's knowledge-work-plugins repository names its example class `AICompanionCtrlEventHandler` and registers it like this:

```cpp
AICompanionCtrlEventHandler ctrlHandler;
aiCtrl->SetEvent(&ctrlHandler);
```

That example overrides five callbacks. `onAICompanionFeatureTurnOffByParticipant` reports a feature turned off before the host joined. `onAICompanionFeatureSwitchRequested` brings a user's toggle request, and `onAICompanionFeatureSwitchRequestResponse` brings the response to the app's own request. `onAICompanionFeatureCanNotBeTurnedOff` lists features that cannot be turned off. `onHostUnsupportedStopNotesRequest` says the host's client doesn't support stopping Notes.